At a property management company, a developer asks the meeting library for the object that handles a feature and gets back an empty pointer. The code compiles cleanly, so he suspects a broken install.

The Zoom plugin's Windows Meeting SDK guide (partner-built, in Anthropic's knowledge-work-plugins repository) points elsewhere. When a controller, the object returned by a call such as `meetingService->GetMeetingRecordingController()`, is `nullptr`, the feature is not available in that SDK app type or in the current meeting state. The guide suggests three checks:

- Confirm that the app is in a meeting, with status `MEETING_STATUS_INMEETING`.
- Verify the SDK app's permissions in Zoom Marketplace.
- Remember that some controllers are only available to hosts or co-hosts.

He can start with timing, since asking before the app is in the meeting is one possible cause, and then look at the app's permissions and the role his bot holds.